An administrator who prefers a browser to an API call can still cap what a Claude workspace uses on a given model. The steps are to choose the workspace from a dropdown menu labeled **Workspace** and to click **Edit** beside the model. Both controls are on the Rate limits page in the Claude Console, which shows the same information that the Rate Limits API exposes programmatically and offers a second route to setting workspace rate limits.